# The Electron Meeting SDK Lifecycle in the Zoom Plugin for Claude

The Zoom plugin is a partner-built Claude plugin for planning, building and debugging Zoom integrations, kept in the anthropics/knowledge-work-plugins repository on GitHub. Among its skills is one for the Meeting SDK, and the Electron part of that skill contains a page titled "Lifecycle Workflow". That page recommends a runtime sequence of seven steps for Electron Meeting SDK integrations.

The seven steps are:

1. Initialize the SDK wrapper.
2. Authenticate with an SDK JWT.
3. Configure meeting parameters and settings controllers.
4. Join or start the meeting.
5. Bind meeting controllers and events.
6. Optionally add raw data and advanced modules.
7. Leave the meeting and release SDK resources cleanly.

Initialization comes first, and the plugin describes it as the `zoom_sdk` level init. Two services then divide the early work. The auth service handles step 2, in which the app authenticates with the SDK JWT, the token that the app presents for SDK authentication. The meeting service handles step 4, in which the app joins or starts the meeting. Configuration sits between the two.

The plugin gives a practical reason for keeping to this order. Controller operations that are called before successful authentication, or before a successful join, usually fail or no-op, meaning that the call has no effect. The qualifier "successful" matters: the condition is that authentication or the join has succeeded, not merely that it has been attempted.